The Value Proposition Comparison is a messaging framework in the competitive-brief skill of Anthropic's marketing plugin, published in the knowledge-work-plugins repository. For each competitor it documents four items. Promise is what the competitor promises the customer will achieve. Evidence is how the competitor proves that promise, such as data, testimonials or demos. Mechanism is how the product delivers on the promise, the "how it works." Uniqueness is what the competitor claims only it can do.